**Q: I'm new to this and keep seeing people say to make the AI "think first." Are there different ways of asking for that?**

There are, and the technique is called chain of thought (CoT) prompting. Anthropic's article "Best practices for prompt engineering for 2026" (November 10, 2025) describes three common implementations. Basic CoT simply adds "Think step-by-step" to the instructions. Guided CoT lays out specific reasoning stages in the prompt. Structured CoT uses tags to separate the reasoning from the final answer.

The article's structured sample asks for a personalized donor email, with reasoning in `<thinking>` tags and the email in `<email>` tags:

```
Think before you write the email in <thinking> tags. First, analyze what messaging would appeal to this donor. Then, identify relevant program aspects. Finally, write the personalized donor email in <email> tags, using your analysis.
```